Leaving a key out of an update doesn't erase it from a Claude Platform user profile's key-value data, so there is no need to resend keys you want to keep. Deleting one takes an explicit empty string, as in `{"trial_cohort": ""}`, while any other value you send overwrites what was stored under that key. This key-by-key merge is how the `metadata` field behaves.